A product manager at a collaboration software company is arguing for building summary features on an outside model. Her team wants evidence that such features save users real time, and that working with the model provider helps engineers.

Slack, a large North American software company and Claude Platform customer, appears on Anthropic's Claude enterprise solutions page with both kinds of evidence. Slack said: "Slack's close collaboration with Anthropic has helped our Engineering and Product teams accelerate prototyping and model testing." On the user side, Anthropic reported that the average user saved 97 minutes per week through summarization and recap features. Claude Platform is Anthropic's route for building Claude into a company's own products through the Claude API, which is the approach she is proposing.